"Delete shared recordings" is the button in Claude for iOS and Android that deletes every voice recording a user has shared with Anthropic. It reaches across every organization that the person uses Claude in. Two other actions also remove shared audio: deleting the Claude account deletes the recordings, and deleting a chat deletes any recording kept from that chat. Voice sharing is available on Free, Pro, Max, and Ultra plans.